The `state` body parameter of Update Compliance Settings (`POST /v1/organizations/compliance_settings`), a beta Claude API endpoint, gives the desired state of the Compliance API. It takes the object form `{"type": "enabled"}` or `{"type": "disabled"}`, and it also accepts the string shorthand `"enabled"` or `"disabled"` in place of the object. The response always returns the canonical object form.

```json
{"state": {"type": "enabled"}}
```

```json
{"state": "enabled"}
```